`thinking-display-updates-2026-08-18` is the beta header that a Messages API request must carry to use thinking `display: "updates"` on Claude Sonnet 5.6. That value returns only a summary of each progress update, meaning the notes that the model writes between tool calls. Summaries of the model's reasoning are not included, so it suits an interface that reports an agent's activity and nothing more. The request body sent along with the header looks like this:

```json
{
  "model": "claude-sonnet-5-6",
  "max_tokens": 16000,
  "thinking": { "type": "adaptive", "display": "updates" },
  "messages": [{ "role": "user", "content": "..." }]
}
```